**How to export a Claude Sheet to .xlsx with the Compliance API**

A Claude Sheet is an Artifact whose `artifact_type` is `claude_sheets`. The Compliance API's Download Code Artifact Content endpoint exports it as a spreadsheet inside a ZIP.

1. Send the request with `multi_file_format=zip`, which a Sheet requires, and save the headers.

```bash
curl "https://api.anthropic.com/v1/compliance/apps/code/artifacts/$ARTIFACT_ID/content?multi_file_format=zip" \
    -H 'anthropic-version: 2026-10-21' \
    -H "Authorization: Bearer $ANTHROPIC_COMPLIANCE_API_KEY" \
    -D headers.txt -o sheet.zip
```

2. Verify the body. A Sheet's ZIP, like a Claude Doc's, always carries a base64 `Content-MD5` header, so compare it with the MD5 of `sheet.zip`. Other downloads differ: a single file has the header only when stored uncompressed, and a ZIP of a version's files never has it.

3. Unzip. Expect exactly one file, `01-<id>.xlsx` (the `<id>` part is opaque), and no `files.json`.

4. Inspect the workbook. It has every tab of the Sheet and, if the Sheet uses dropdowns, one more hidden tab listing their options. Charts, conditional formatting and comments, among other things, are not exported.

5. Check the formulas. One that .xlsx cannot hold is written as its result. If the Sheet's formulas could not be calculated in time, every formula shows `#VALUE!` where its result belongs.

Two `422` errors mean no workbook was produced. `document_too_large` says the export is over 16 MiB; do not retry. `document_unavailable` says nothing can be returned as an .xlsx file, for example because the Sheet is in the trash, and a retry helps only once that changes. The same two codes apply to Claude Docs, where having no text tab is another cause of `document_unavailable`.